**Q: Reviewing a pull request that hard-codes `anthropic-version` on a TypeScript SDK call. Should I approve that?**

Ask for a reason first, because the header normally needs no attention. The Anthropic TypeScript SDK sends `anthropic-version` automatically, using the API version that belongs to the SDK's major version.

An override is possible through the `headers` option in the second argument of a request, which is probably what you're looking at:

```typescript
const message = await client.messages.create(
  {
    max_tokens: 1024,
    messages: [{ role: "user", content: "Hello, Claude" }],
    model: "claude-opus-5-6"
  },
  { headers: { "anthropic-version": "My-Custom-Value" } }
);
```

It comes with a warning: doing this might result in incorrect types and other unexpected or undefined behavior in the SDK. Without a real need for a different value, the line can be deleted.